A go-live checklist for a ski-resort booking assistant lists the bucket, the key and the new workspace for one resort operator. The developer wonders whether any setting on that workspace can't be turned off later.

One can't. When Enterprise Frontier Safeguards (EFS), a beta feature of Claude Platform, is enabled on a workspace linked to a customer, Access Transparency turns on for that workspace and stays on permanently. That is only one of the changes that EFS makes. EFS also carries a rule against protected health information.

An Organization Admin should read both what EFS changes and that rule before creating the workspace. The order matters because other parts of the setup are also fixed: the workspace's customer can't be changed or removed afterward.